httpx2 is the library behind the HTTP layer of Anthropic's Python SDK 1.0. Anthropic describes it as a maintained, API-compatible fork of httpx, the library that the SDK's HTTP layer used before this release. The move has a side effect for httpx-based tracing or mocking tools, which stop seeing SDK traffic unless the application calls `httpx2.alias_httpx()` at startup.